A university librarian who codes on the side wants staff to type a question to a bot in chat. She has to find out what the person typed, who typed it and where the answer should go. In the Zoom Team Chat chatbot example from the Zoom plugin (`anthropics/knowledge-work-plugins`), all of that arrives with the `bot_notification` event, which a slash command or a direct message triggers.

The event's payload carries four fields that the handler reads: `toJid`, `cmd`, `accountId` and `userName`. The `cmd` field holds the text the user sent, and `userName` names the sender in the log. The example passes `toJid` and `accountId` to its send functions, which put them in the outgoing message as `to_jid` and `account_id`.

```javascript
async function handleBotNotification(payload, res) {
  const { toJid, cmd, accountId, userName } = payload;

  console.log(`${userName} sent: ${cmd}`);
  // ...
}
```

A reply then looks like `sendTextMessage(toJid, accountId, 'Pong! 🏓')`.